A day-long session with Claude can outlast its first summary: new turns accumulate behind it and the token count climbs again. The application can simply request another summary. The result absorbs both the old summary and all the messages that followed, so the latest block alone is sent from that point on. This is repeated on-demand compaction (Claude API beta, `compact-2026-09-04`), triggered by sending the `compaction` parameter on a conversation that begins with a block.